**Q: How do I install srt and run something in it?**

Anthropic Sandbox Runtime (`srt`) is installed globally with npm:

```bash
npm install -g @anthropic-ai/sandbox-runtime
```

To sandbox a command from the command line, pass it to `srt`:

```bash
srt "curl anthropic.com"
srt "cat README.md"
```

The first example runs a network request under the sandbox's network restrictions, and the second reads a file under its filesystem restrictions. The command line is one of two ways to use the package: it is a standalone sandbox implementation that works both as a CLI tool and as a library.